Permanent loss of saved projects is the result of one particular way of removing the standalone Claude Science app on Windows. An ordinary uninstall leaves the data folder (`.claude-science` in the home folder, or a location you selected) intact, and its contents remain ready to add to Claude without the app. The option to avoid, because it wipes that work for good, is the `--purge` flag.